Before shipping a change to a legal document translation product, a reviewer asks which special header the new requests must carry. The change lets Claude continue the conversation while a long contract is translated by an outside system, a job of several minutes.

The feature in use is async tools on the Claude Messages API, and it needs no beta header of its own. Everything that makes a call async sits in the request body. The `tools` array declares the wait tool, which Claude calls when it has nothing else to do or say until a result arrives:

```json
{ "type": "wait_20261101", "name": "wait" }
```

The application then answers the translation call right away with a running result:

```json
{ "type": "tool_result", "tool_use_id": "toolu_01", "content": "Translation started.", "status": "running" }
```

A second `tool_result` with the same `tool_use_id` delivers the translation's outcome when it's ready.